`ANTHROPIC_AUTH_TOKEN`, like `ANTHROPIC_API_KEY`, wins credential precedence in the Anthropic SDK. While either variable is set, the SDK authenticates with it and does not use Workload Identity Federation, the feature that exchanges an identity provider's JWT for a short-lived Anthropic token. To make the SDK federate, unset whichever variable is present:

```bash
unset ANTHROPIC_AUTH_TOKEN
unset ANTHROPIC_API_KEY
```